**How `GetAlerts` formats alerts (C# MCP weather server)**

The `GetAlerts` tool in the C# weather server of the Model Context Protocol (MCP) tutorial turns each National Weather Service alert into five labeled lines, all read from the alert's `properties` object. It then joins the alerts into a single string with `"\n--\n"` between them. In the code, `alerts` is the enumerated `features` array of the response.

```csharp
return string.Join("\n--\n", alerts.Select(alert =>
{
    JsonElement properties = alert.GetProperty("properties");
    return $"""
            Event: {properties.GetProperty("event").GetString()}
            Area: {properties.GetProperty("areaDesc").GetString()}
            Severity: {properties.GetProperty("severity").GetString()}
            Description: {properties.GetProperty("description").GetString()}
            Instruction: {properties.GetProperty("instruction").GetString()}
            """;
}));
```